An aquarium-care assistant looks healthy: nearly every follow-up reads a large number of tokens from the prompt cache. Its maintainer wonders whether all those turns can be marked as fine without further inspection.

Cache diagnostics on the Messages API separates two cases behind a high `usage.cache_read_input_tokens`. Both assume that the turn passed a real `previous_message_id`, meaning the `id` of the previous response.

- With `diagnostics: null`, the cache hit and there is nothing to do.
- With a `cache_miss_reason` whose `type` is one of the `*_changed` values, such as `messages_changed`, something changed late in the prompt, yet an earlier `cache_control` breakpoint (a marked caching point) still hit. This combination is rare.

The second case is worth fixing, though its impact is low. The `type` names the cause. For `messages_changed`, keep the history append-only and echo assistant `content` and tool results back verbatim.